**End-to-end flow of an MCP client with Claude**

The end-to-end flow of an application that pairs Claude with a Model Context Protocol (MCP) client has five steps:

1. The application sends the list of available tools to Claude.
2. Claude decides to use a tool.
3. The MCP client calls that tool on the MCP server.
4. The server returns the result.
5. Claude responds with the information.

In the Claude Academy course on Claude with Google Cloud's Vertex AI, a question about the contents of report.pdf should lead Claude to the example tool `read_doc_contents`.